**Q: PR Steward stopped and said several of its requests to the model were declined. Is it free to just kick it off again?**

A new session isn't free, because it's billed as usual. When Claude Code's PR Steward comments `Claude PR Steward stopped watching this pull request because several of its requests to the model were declined`, it stopped so that it wouldn't keep sending requests that were being declined.

You can finish the remaining work on the GitHub pull request yourself, or start PR Steward again if the comment says how. Before restarting, keep in mind that the new session can also stop if its requests keep being declined.